**Telling workspace owners that their bucket failed**

To warn the right teams after a customer-owned storage bucket fails, you first have to work out which Claude API workspaces depend on it, and the storage event from organization webhooks (beta) doesn't say. Take the bucket's `estrg_` ID from the event. Request your workspace list with the header `anthropic-beta: efs-2026-10-01`, setting `include_default=true` on the call. Keep every workspace where that ID appears in an `external_storage_id` field under `inference_data_privacy`.